**`content` of a `user.custom_tool_result` event**

`content` is the optional array holding what a custom tool returned, on the `user.custom_tool_result` event of Managed Agents sessions (beta, Claude API). It accepts text blocks, image blocks (base64 data or a URL), document blocks (base64 data, text or a URL) and search result blocks. A `search_result` block holds a web search result:

```json
{
  "type": "search_result",
  "source": "https://example.com/tides",
  "title": "Tide tables",
  "content": [{"type": "text", "text": "High tide is at 06:40."}],
  "citations": {"enabled": true}
}
```